**Flagged for an install that isn't written anywhere**

Nobody on Aisha's game-tools team wrote an install command, yet the Claude plugin directory's scan reported **Installs code in a way the directory can’t check** on their new plugin. The only command involved is a hook that starts one of their files with `bun`.

The runtime is the cause. Both `bun` and `deno` can download what a file imports, so the scan flags a command in a hook, a skill's `` !`…` `` line, or a script that runs a file with either one. For an organization with Verified status, such as Aisha's, it refuses a new plugin with this problem and an update that adds it. A live version that already has it can stay as it is.

She changes the command to run the file with `bun --no-install` or `node`. A hook that runs a non-shell plugin file is still held for a reviewer.